A build should break when a commerce agent develops a failure that wasn't already known. The commerce-builder command `/author-commerce-evals` achieves this in its final step by having CI replay recordings against a baseline file of known failures stored next to them. Those recordings come from live runs, whose failure reports name the scorer and say whether the fault lies with the agent or with the case. Any edit to a prompt, a skill or the runtime calls for re-recording and a baseline refresh within that same change, while the commerce-evals skill's run pattern governs the schedule of live runs.